**Can I force a tool call on Claude Sonnet 5.6?**

Not through tool choice. Tool choice is the Messages API setting that governs tool calling, and Claude Sonnet 5.6 accepts two of its values: `auto` and `none`. The values `any` and `tool`, which are known as forced tool use, can make the request fail with a 400 error. Code coming from Claude Sonnet 5, Claude Sonnet 4.6, Claude Sonnet 4.5, Claude Sonnet 4, Claude Haiku 5.5, or Claude Haiku 4.5 should be searched for those two values, since forced tool use is among the biggest changes from each of those models. Where you find them, replace them with an alternative to forced tool use.